# How to Set Up the litigation-legal Plugin

These steps cover first-time setup of the Litigation Counsel Plugin (`litigation-legal`) from Anthropic's claude-for-legal repository.

**1. Connect a research tool first.** The plugin's README gives this advice because the citation guardrails depend on it. With no research tool, every cite is tagged `[verify]`, and the reviewer note above each deliverable records that sources weren't verified. The plugin still works in that state; a connected tool lets it do more of the verification. The legal research connectors are:

- CourtListener, for U.S. court opinions, PACER dockets and citation verification
- Trellis, a state trial court dataset covering dockets, rulings, verdicts, and judge and opposing counsel analytics
- Everlaw, for your eDiscovery projects
- Aurora, for read-only Consilio ediscovery with every record cited to source

**2. Run the cold-start interview.** This skill builds the house practice profile, which covers risk calibration, landscape and style.

```
/litigation-legal:cold-start-interview
```

**3. Check the general connectors.** Two ship in `.mcp.json`. Slack lets the plugin search messages, read channels and find discussions, and Google Drive lets it search, read and fetch documents. The plugin is designed to be useful with nothing connected. Integration skills for Relativity, DISCO, CLMs or email can be added later without changing the core architecture.

**4. Plan the weekly outside-counsel emails.** The oc-status skill drafts status-request emails to outside counsel (OC) across the portfolio, as markdown and Gmail drafts.

```
/litigation-legal:oc-status
```

Gmail drafts require a Gmail MCP server that is configured in your environment and authenticated, since it is not bundled. Otherwise the command falls back to markdown drafts for manual sending.